**I guessed that Zoom Mail scopes would start with `zoom_mail:`, the way Zoom Events ones start with `zoom_events:`. Did I guess right?**

Only the Zoom Events half is right. In the granular OAuth scopes reference of the Zoom plugin, found in Anthropic's knowledge-work-plugins repository, the Zoom Mail API scopes begin with `email:`. Getting a draft uses `email:read:draft`, and sending an email uses `email:write:send_msg`. The Zoom Events Tickets and Video On-Demand scopes do begin with `zoom_events:`, as these examples show:

```
email:read:draft
email:write:send_msg
zoom_events:read:ticket
zoom_events:write:vod_channel
```